# Code Review: A Pull Request That Deletes `roots` From an MCP Schema

**The change.** Citing SEP-2577 (created 2026-04-14), a contributor removed the `roots` field from `ClientCapabilities` in the Model Context Protocol (MCP) TypeScript schema for the deprecating version, and asked where the SEP's reference implementation could be found. The field declares support for Roots, the feature that tells servers which directories or files to operate on.

**Review: changes requested.**

*Restore the field and annotate it.* SEP-2577 deprecated Roots, along with Sampling (server-requested LLM completions) and Logging (server log messages), without removing any types. The expected edit is a JSDoc tag:

```typescript
/**
 * Present if the client supports listing roots.
 *
 * @deprecated Deprecated as of this specification version. Will be included
 * in all versions released within one year, then may be removed.
 */
roots?: {
  listChanged?: boolean;
};
```

*The deletion breaks a MUST.* All specification versions released within one year of the deprecating version's release MUST keep the three features, marked as deprecated.

*It also breaks the compatibility promise.* The SEP stated that deprecated features go on working identically during the deprecation period, with no wire-level changes and no backward compatibility issues.

*Low usage does not justify the cut.* The SEP acknowledged low adoption and still rejected immediate removal, because the features were in use. Users, client and server owners, and SDK builders would all have faced needless churn. The deprecation window exists so that they can migrate on their own schedules.

*There is no reference implementation to look for.* SEP-2577 required none, since it adds no protocol behavior and only labels existing functionality as deprecated.

Before merging a revised change, the author should check the current MCP specification and its changelog, because a Final SEP does not reflect changes made after finalization.